A team running a real-estate listing assistant on the Claude API keeps a maintenance checklist with a single item: confirm that the model ID has not been retired. The lead developer assumes that as long as the model name is current, the rest of each request will stay valid.

The checklist needs a second item. Anthropic deprecates more than models: from time to time it also deprecates request parameters, the settings sent along with a request, when they no longer apply to current models. Its list of API parameter deprecations gives each parameter's status, behavior and recommended replacement.

One entry covers `temperature`, `top_p` and `top_k`. They are removed in API version `2026-10-21`, where they return a 400 error, and the recommended replacement is to omit them and use prompting. The team should compare the parameters that its assistant sends against that list.